**Replacing in-memory sorting in an admin tool**

Hannah administers her company's Claude Platform organization with a C# console tool. To print an alphabetical roster, the tool downloads the whole list of user profiles and sorts it locally, and she would like to drop that step.

Version 12.45.0 (2026-09-01) of the Anthropic C# SDK added sorting of the user profile list by name with `order_by=name`. After upgrading to 12.45.0 or later, Hannah can request the list in name order.

Three other additions in that release concern administrators like her. User profiles gained the field `external_user_onboarded_at`. The endpoints that list organization rate limits gained pagination support, so a tool can read their results page by page. The SDK also gained support for organization compliance settings in the Admin API.